**Which pages does the SEO audit in the Small Business plugin actually pull?**

The audit checklist in the seo-ai-visibility skill of Anthropic's Small Business plugin lists eight targets. Five are ordinary pages: the homepage, each service or category page, location pages, the contact and about pages, and recent items from the blog or resources area. Three are files at the root of the site. `/robots.txt` holds crawler rules, including rules for AI crawlers. `/sitemap.xml` shows whether pages are discoverable at all. `/llms.txt` is the third. The checklist includes location pages because local search depends on those pages existing and being distinct from one another.